**Tines and MCP**

Tines, a workflow orchestration and automation platform, was exploring how to embed its capabilities in AI tools that teams already use, according to Anthropic's case study. Product lead Stephen O'Brien named MCP (the Model Context Protocol) as a current trend. He said Tines was looking at how it might offer its connectivity power "in more remote places, like Claude Code or third-party AI chat tools that teams have adopted." He described this as something under consideration.